A routine that halts at an approval prompt, or a sandboxed shell command that now asks before running in a Claude Desktop Code session on macOS or Linux, can trace back to v5.11492.5 (2026-11-13). With that version, most such commands needed approval in Manual and Accept edits modes, while in Auto mode many went through a check. A user who prefers the earlier behavior edits `~/.claude/settings.json` and adds `"autoAllowBashIfSandboxed": true` inside its `sandbox` block, creating it if needed.